Monday's test run of a podcast show-notes generator built on Claude scored 100%. Tuesday's run, with nothing changed, scored 87.5%. The developer has eight episode transcripts in his test folder, and one of them, a rambling three-guest panel, passes on some runs and fails on others.

The problem is the size of his eval, meaning the example inputs, the runner and the grading that measure the app. With fewer than fifteen inputs, a single flaky case (one whose result varies between runs) swings the whole score. Among eight cases, that panel episode alone is worth 12.5 points.

A first eval for a Claude application should hold roughly fifteen to a hundred inputs. At forty transcripts, the same unstable episode moves the score by 2.5 points. The five to ten examples that someone writes from memory serve as a seed for the set and need more cases added.